The Android architecture concept in the Video SDK skill of the partner-built Zoom plugin, kept in Anthropic's knowledge-work-plugins GitHub repository, describes how a Zoom Video SDK app on Android is laid out. The Android UI layer calls a component named the Session ViewModel / Controller. That controller has two outgoing connections: one to the Zoom Video SDK for Android and one to a Token API. In this layout the UI layer reaches both of them by way of the controller.